**The stream ended without `message_stop`**

A network failure cuts off a streamed reply partway, and the client can't tell what the server did next. It might still have been generating, or it might already have saved the response. For a continue request on a Claude API message thread (the beta that sends only new messages each turn), begin by repeating the request unchanged. Should the API reject that, replaying your exact full conversation through a new create request is safe. The rejections that call for this replay are `thread_already_continued` and `thread_continue_in_flight`.